**Creating a tunnel when federation rules are out of reach**

A role that may create MCP tunnels but cannot manage federation rules still goes through the same creation steps in the Claude Console. One thing differs: a notice occupies the spot of a control, and the deployment falls to the manual flow. The missing control is the **Set up programmatic access** toggle, which roles with that permission see, switched off by default. MCP tunnels on Claude Platform are in research preview.